**Q:** My `fetch_page` tool returns the raw page text and nothing else. With async tools on the Claude Messages API, should I be adding anything around it?

**A:** Add where the text came from. When a `tool_result` passes third-party text to Claude, have your code state the origin in that same result, for example that the text is the body of an email from an outside sender, or here, a fetched page. While an async call is pending (`status: "running"`, real result sent later), Claude sometimes treats text in another tool's output as that call's result. Labeling the origin lowers the prompt injection risk but doesn't remove it, so approvals for risky steps still belong in your code. In Python:

```python
text = "The following is a page fetched from an outside website:\n" + page_text
```